One extra linking attempt is the first remedy for a particular Azure failure in the Verification Portal for Claude Platform, with your account team as the fallback if it repeats. That failure reads “Claude usage in this subscription is already linked somewhere else”. The retry is not for companies whose customers use Claude through their product, who should go to the account team without linking again. A different failure calls for giving the account team your subscription ID, and its wording is “This subscription couldn’t be linked”.